Viktor, a new hire at an insurance firm, has stripped everything away. He started Claude Code from an empty directory with `CLAUDE_CONFIG_DIR` pointing at a fresh folder in place of `~/.claude` and `--setting-sources user` disabling project configuration. The unwanted behavior showed up anyway, and he's tempted to comb through his `CLAUDE.md` once more.

That would be wasted effort. A problem that persists in a clean-configuration session originates outside user and project configuration. Two places deserve a look.

Managed settings are one, because they still apply in a clean session. Running `/status` inside the session lists the active settings sources and shows whether managed settings are in effect. His shell is the other: environment variables can set some Claude Code settings and act as an override layer. After both checks, Claude Code's general troubleshooting guidance is the next stop.